**The Evernote plugin for Claude: an overview**

Evernote is one of the plugins listed in the Claude marketplace, at claude.com/marketplace/plugins/evernote. Its listing summarizes the purpose in one sentence: "Connect Evernote to search, edit, and organize your notes, create new ones, and bring your knowledge into every conversation."

The component that does this work is called the Evernote MCP server. According to the listing, this server is the link between a person's Evernote account and their AI tools. Once the two are connected, the tools can work from the notes, documents and files the person has already collected. The listing describes three broad activities: searching across years of captured material, editing and organizing what is there, and filing new work straight back into notebooks. The connection therefore runs in both directions, since material can be read out of Evernote and results can be written back into it.

At the level of a single note, the listing puts the capability under the heading "Read, write, and edit real notes." The server can fetch a note's full content together with its tags and attachments. It can create a new note in the right notebook, and it can update the title or the body of an existing one. If something ends up in the trash, the server can restore it.

The listing also states the boundary on all of these actions: "Everything happens inside your own account, under your existing permissions." The Evernote MCP server reads, writes and restores within the user's own Evernote account, and the permissions that apply are the ones that user already has.